**Bringing Claude Science work from an earlier account into a team**

A scientist who used the standalone Claude Science app on an individual plan, then joined a team's plan, can often carry both sets of projects into Claude. What matters is that the older work sits on the computer the person is moving from. Not every organization's work may cross into a different organization, so some projects can be excluded. The member, not the admin, chooses what to add, and does so from the machine that ran the app by visiting claude.ai/move-claude-science.